**Getting another model to answer a blocked Claude API request**

An application built on the Claude API may need a second model to respond when the safety classifiers of Claude Opus 5, Opus 5.5, or Opus 5.6 block a request. That handoff is not active by default on the API, so the work belongs to the API customer. Without it, a blocked request comes back as a 200 response with a stop reason. To get the handoff, the customer must opt into and configure fallbacks.